**Q: I saw a warning about large MCP output in Claude Code and assumed 10,000 tokens is the cap. Can I raise it?**

You're looking at two separate numbers. The 10,000-token figure is a warning threshold: the transcript viewer displays a warning when any MCP tool output exceeds it, and it's fixed.

The actual maximum is 25,000 tokens by default, and you can adjust that one. Set `MAX_MCP_OUTPUT_TOKENS` in your shell before starting Claude Code:

```bash
export MAX_MCP_OUTPUT_TOKENS=50000
claude
```

The warning will still show above 10,000 tokens after you raise the limit. The variable applies to tools that don't declare their own limit through `anthropic/maxResultSizeChars`, and to tools returning image data. It doesn't change the separate 50,000-character threshold for saving foreground text results to a file.